**Runbook: leaving an eval round to run overnight**

Use this before walking away from a round of `/claude-api hillclimb`, the loop that changes a Claude-powered app and re-runs a fixed eval to see whether the metric moved.

1. **Check whether the round may run unattended at all.** Compare the files in the round's patch with `_state.json.harness_paths`. Any overlap makes the next run halt for `--approve-harness`. The user has to see the diff and give an OK, so get that before leaving.

2. **Inspect the retry logic.** Retries must back off with jitter. On a quota shared with others, a hot retry loop combined with full concurrency converts somebody else's burst of traffic into zero-scores in your eval.

3. **Raise concurrency to the rate limit.** Once backoff is in place, keep the runner maxed out. The loop can advance only as quickly as each pass completes.

4. **Clear the three gates.** They are a one-case premise probe for rounds that change a config lever rather than prompt content, a printout of the scope the runner resolved, and a canary. The price of each is one case at most, compared with a pass that consumes the whole set.

5. **Read the canary result yourself.** An overnight pass is unattended, so the canary applies. Run a single case, then compare its error and latency profile with what the baseline showed. If it looks degraded, hold the round rather than burning it.

6. **Launch the full pass** only when steps 1 to 5 are clean.